**`speed: "fast"` in Claude API server-side fallback**

Server-side fallback is the Claude API feature that retries a refused request on another model. When the request sets `speed: "fast"`, each fallback attempt runs and is billed at fast speed, provided you have fast mode on that fallback model. Without fast mode on the model, or once that model's fast mode rate limit is reached, the attempt runs at standard speed. An individual fallback entry can carry its own `speed` value, and that value overrides the default behavior.